Priya maintains release scripts and has given Claude Code a broad allow rule for shell commands. She wonders whether a delete wrapped in parentheses, or buried inside an `echo`, could wipe her home folder unnoticed.

Claude Code's critical-path check covers those forms. Critical paths are the directories it protects from `rm` and `rmdir`, such as the filesystem root, the home directory, and the working directory. The check looks inside subshells written with `(...)`, brace groups written with `{ ...; }`, command substitution with `$(...)` or backticks, and process substitution with `<(...)`. It recognizes the home directory as the target in both of these commands:

```bash
(rm -rf ~)
echo "$(rm -rf ~)"
```

No allow rule approves a removal recognized this way. The check can still miss some commands, so it doesn't replace an operating-system control such as sandboxing.